**Briefing: Why Wedia Group Chose Claude**

**The company.** Wedia Group is a small European software company that provides digital asset management (DAM) solutions, which let businesses organize, search and use their visual content. Its platform runs Claude in Amazon Bedrock, with three aims for clients: better generation of metadata (the descriptive information attached to an image), multilingual support and an improved user experience.

**Privacy.** Wedia required enterprise-level security for its customers' data. CTO and co-founder Olivier Grenet explained, "We partnered with Anthropic because privacy is paramount to us and our clients." He described an experience with another large language model (LLM) provider, which told Wedia that images would remain private but communicated vaguely. As a result, Wedia could not assure its customers that their data was secure. In Grenet's account, the privacy-centric architecture and transparent approach of Anthropic and Amazon Bedrock allow Wedia to trust that there are no data leaks and to pass that trust on to clients.

**Languages.** Claude's multilingual capabilities were another key factor. Wedia's system can automatically produce image descriptions in over 20 languages and can translate captions and metadata into multiple languages, which serves multinational enterprise clients better. Grenet put it this way: "Claude allows all this information to be brought together in several languages."

**The CTO's assessment.** Grenet returned to trust when he summarized the result. "Claude lets clients do in seconds what used to take hours," he said. "It puts AI power in creatives' and marketers' hands through an intuitive experience they can trust."